# Worked example: one MCP SEP from first draft to `Final`

This example follows an imaginary SEP, a numbered Model Context Protocol (MCP) proposal, through the review flow in SEP-1850 (accepted 2025-11-28, and kept as a historical record without later changes). The author is Ana. The sponsor, a Core Maintainer or Maintainer who champions the proposal, is Ben.

**Before sponsorship.** Ana's pull request is open and she is seeking a sponsor. A time limit matters here: had six months passed without one, Core Maintainers could have closed the pull request and marked the SEP `dormant`. Ben agrees well before that point, and the SEP enters `Draft`.

**From `Draft` to `In-Review`.** Once the SEP is ready, Ben initiates formal review by making this transition. He also raises the proposal to the Core Maintainers and ensures that it is presented at the Core Maintainer meeting, where he and Ana both present.

**`Accepted`.** In this example the review goes well and the SEP reaches the third stage. A reference implementation is under way, and Ana links its pull request to the SEP, because reference implementations must be tracked via linked pull requests or issues.

**`Final`.** Ana asks whether acceptance is enough to finish. It is not: the reference implementation must be complete before the SEP is marked `Final`, and Ben is responsible for tracking that progress. When the work is complete, the SEP can take the last step of `Draft → In-Review → Accepted → Final`.

Other proposals end in one of the additional terminal states: `Rejected`, `Withdrawn`, `Superseded` or `Dormant`.